**Manual**, **Off** and **Only when tagged** are setting values that keep Claude Code's PR Steward from starting by itself on a GitHub pull request. **Manual** is a value of the repository's PR Steward setting, while **Off** and **Only when tagged** are values of your own PR Steward option. On a pull request opened by a person, you start PR Steward in these cases by commenting `@claude steward`.